Mei opens Claude Code just as her company's documentation service restarts and returns a 503. She has three tool connections that all failed to come up, and she wants to know which will get another attempt automatically.

All three are Model Context Protocol (MCP) servers, and the answer depends on the transport. When the first connection to an HTTP or SSE server fails with a transient error, such as a 5xx response, a refused connection, or a timeout, Claude Code retries up to three times. If it still fails, the server is marked as failed. The documentation service, an HTTP server, gets these retries.

Her stdio server and her WebSocket server do not, because first connections of those types are excluded. In an interactive terminal session, Mei opens `/mcp` and selects **Reconnect** from each server's menu.